Capturing an image takes time, and the outcome isn't text. A tool in the Anthropic TypeScript SDK can handle both points: it awaits the slow work, then gives back an array containing an image content block with `type: "base64"`, the encoded `data` and a `media_type` under `source`. That logic goes in the async `run` function passed to `betaZodTool`, the beta helper imported from `@anthropic-ai/sdk/helpers/beta/zod`. The example assumes an application function named `takeScreenshot`.

```typescript
run: async (input) => {
  const result = await takeScreenshot(input.url);
  return [{ type: "image", source: { type: "base64", data: result.screenshot, media_type: "image/png" } }];
}
```